Rhiannon manages identity and access at a manufacturer using Claude Enterprise. Hearing that Claude will run code in a cloud machine during conversations, she opens two tickets: one to set up another login, and one to ask whether code in that machine could sidestep the rules she set for connected tools.

Both have short answers under the unified Claude experience, which merges Chat and Cowork. Identity carries over: SSO (SAML/OIDC), SCIM provisioning, and tenant restrictions apply, with no separate sign-in. Connector policies, meaning Blocked, Needs approval, and per-role restrictions, are enforced by Anthropic outside the sandbox, the isolated cloud machine where code and file work runs. That enforcement happens on every remote connector call. If Rhiannon wants Claude to ask permission, she turns off Always allow.